**Q: I'm new to advising and my calendar is wall-to-wall client reviews. A colleague told me Claude's Financial Advisors plugin helps both before and after a meeting. Is that so, and what would I type?**

Your colleague is right. The Claude marketplace listing for Financial Advisors shows two meeting uses, each with an example prompt that uses a sample client name. Pre-Meeting Prep gets the advisor ready for a scheduled client review, and its example is "Prep me for my 2pm review with the Nguyen family". Post-Meeting Follow-Up comes after the conversation, and its example asks for two pieces of writing: "Draft the recap email and CRM notes from today's meeting with Sarah Chen". A CRM is a customer relationship management system.